**Why MCP defaults to 2020-12 and not draft-07**

Two Model Context Protocol (MCP) SDKs already leaned toward JSON Schema 2020-12: the Go SDK, and the Python SDK through Pydantic. That version was also the stable one as of 2025, and it brought stronger validation and schema composition support. In community discussion, several maintainers and other members favored it over draft-07. Those considerations together formed the case for the default dialect chosen in SEP-1613, the MCP proposal created on 2025-10-06.